Researcher is Microsoft's reasoning agent in Microsoft 365 Copilot, meant for complex, multistep research. As described in Anthropic's September 24, 2025 announcement of Claude in Microsoft 365 Copilot, it reasons over the web and trusted third-party data, and also over a user's work content, which includes emails, chats, meetings, files and more.